Placing whiteboards inside a Zoom Whiteboard project and taking them out again are separate API calls with separate scopes. Moving them in is treated as a write, `whiteboard:write:project_whiteboard`, and removing them is treated as a delete, `whiteboard:delete:project_whiteboard`; either one can carry the `:admin` suffix. The pairing is given by the granular OAuth scopes reference, a table of Zoom endpoints and scope strings in the oauth skill of the Zoom plugin in Anthropic's knowledge-work-plugins repository.